**I only use named arguments in PHP. Is there anything to fix in how I build Claude messages?**

*Every message in our app comes from `MessageParam::with(role: ..., content: ...)`. We're moving to Claude API version `2026-10-21`.*

Those calls can stay exactly as written. The Claude PHP SDK for API version `2026-10-21` keeps both `MessageParam::with()` and its beta counterpart, `BetaMessageParam::with()`, and named arguments need no edits. The difference is in the return value. `MessageParam` is now a union with one class per role, and `with()` hands back the class that goes with the `role` you passed:

```php
// Returns a UserMessageParam
$message = MessageParam::with(role: 'user', content: 'Hello, Claude');
```

Positional calls are a separate case, because `role` has become the first parameter.